The **Compliance API** toggle sits on the Compliance page in the Claude Console. Check that it's on before sending requests to a Claude Platform on AWS workspace that uses Enterprise Frontier Safeguards (EFS, beta), and keep it on afterward. Any request sent while the Compliance API is off might have no Transcript, the record that Anthropic sends to your bucket for your team to read. Switching the toggle on later doesn't guarantee that those earlier requests get one.